A real estate app asks Claude to order property valuations that take a while. One valuation comes back, the request passing it along fails with 404 `thread_not_found`, and the developer wonders whether the figure can still be delivered.

It can. The app uses async tools on a message thread, the Messages API beta that briefly stores a conversation on the server. Recovery means replaying the conversation from the app's own copy in a new create request that includes the result. A create request accepts every result that a request without `thread` accepts.

In this Python SDK example, `history` is the saved conversation, `new_messages` holds the valuation result, and `SYSTEM` and `TOOLS` are the app's prompt and tool list:

```python
reply = client.beta.messages.create(
    model="claude-opus-5-6", max_tokens=16000,
    system=SYSTEM,
    tools=TOOLS,
    messages=history + new_messages,
    thread={"type": "create"},
    betas=["message-threads-2026-08-12"],
)
```

Later turns continue from `reply.id`.